Late on a Friday, Amara, who sells handmade soap online, skims drafted customer replies and rarely reads the small print at the bottom. She worries that a missing payment record could slip past her.

The ticket-deflector skill in Anthropic's small-business plugin tells Claude to put a data-gap notice, a note that some needed information could not be found, inside the draft at the exact sentence where it matters. The skill's gotchas file shows this example:

> Hi Sarah, thanks for reaching out. I've looked into your order *[Note: No PayPal transaction found for this email — verify order ID before sending]* and want to get this sorted.

The approach it rejects is drafting as if all data were available and then adding a footnote such as "Note: I couldn't find a PayPal transaction." With the notice inline, Amara sees the problem before clicking send.